**Worked example: how a multi-month view caught a respiratory spike in Burkina Faso**

The International Rescue Committee (IRC), a humanitarian organization that delivers health care and aid, used Claude Enterprise to build an offline health dashboard. The dashboard is a single HTML file into which staff drag a facility's Excel file of aggregate figures. Anthropic's customer story on the IRC describes one case in which it changed what a team could see.

**The starting limitation.** Teams had been reviewing their data one month at a time. Under that routine, multi-month trend analysis, meaning the comparison of an indicator across a run of months, was impossible. The dashboard made it possible.

**The signal.** With several months in view, the IRC's Burkina Faso team caught a spike in respiratory infections in February 2026. More than 25,000 pneumonia cases appeared in that single month.

**The explanation.** The team traced the spike to harmattan winds that were unusually warm and dusty and that arrived ahead of the usual seasonal peaks.

**The use.** According to the customer story, the team can now anticipate surges and plan three things accordingly: staffing, supplies and outreach.

Timing is the reason this matters to the IRC. Kristy Crabtree, its global lead of technology for programs, described the earlier problem this way: "With health programs, there's a lot of seasonality to it, or windows for intervention periods close." She added, "You might catch something, but it's too late to do anything about it."